**Q: I'm new to Anthropic's financial-services repo and saw a folder called comps-analysis. What does it actually do?**

A: It is a skill included in the market-researcher agent plugin of the GitHub repository anthropics/financial-services. "Comps" is short for comparable company analysis, which assesses a company by comparing it with its peers. The comps-analysis skill teaches Claude to build such analyses to what it calls an institutional-grade standard, combining three things: operating metrics, valuation multiples and statistical benchmarking. The deliverable is a structured Excel workbook or spreadsheet for peer comparison. The repository's README notes that its agents draft analyst work product for review by a qualified professional and that nothing in the repository is investment advice.